# Three platforms compared: EFS storage rules and setup paths

Where you run Claude decides how much data must go to your own bucket under Enterprise Frontier Safeguards (EFS), a beta offering. The bucket arrangement is called customer-owned storage. Sealed Safety Data means prompts, responses, and model reasoning in Anthropic's encrypted format, a Transcript is a readable prompt and response, and Safety Cases are items your team reviews.

| Platform | Sealed Safety Data | Transcripts and Safety Cases |
| --- | --- | --- |
| Claude Platform | Your bucket is required | Your bucket is optional |
| Claude Models on Google Cloud (Anthropic managed) | Your bucket is required | Your bucket is required |
| Claude Platform on AWS | Your bucket is required | Your bucket is required |

Only Claude Platform leaves a choice, and that choice never extends to Sealed Safety Data.

**Setup on Claude Platform.** Create the bucket, its key, and its roles, then connect them in the Claude Console. The Admin API is a second route for registering, activating, and attaching the bucket, although the setup file still comes from the Claude Console.

**Setup on Claude Models on Google Cloud (Anthropic managed).** Turn on EFS for a workspace, then choose the storage and key for that workspace.

**Setup on Claude Platform on AWS.** The outline is the same: enable EFS for the workspace and select its storage and key. You supply the storage and hold the data under your own access policies and audit logging. Once a response has been generated and the prompts and responses are written to your bucket, Anthropic promptly deletes them.